# Who controls what: permissions, hooks and the sandbox in Claude Code 2.1.345

Version 2.1.345 of Claude Code changed which mechanisms can approve or exempt an action. The table compares them.

| Mechanism | Effect in 2.1.345 |
|---|---|
| Hooks of skills, commands and agents | Auto mode ignores their approvals |
| Hooks in settings and plugins | They can still approve in auto mode |
| `sandbox.autoAllowBashIfSandboxed` | It no longer approves sandboxed Bash commands in auto mode |
| An ask rule on all of `Bash` | In auto mode it asks for sandboxed commands too |
| `sandbox.allowManagedExcludedCommandsOnly` (new, managed) | With it, only admins can exclude commands from the sandbox |
| `permissions.webFetchAllowRulesSkipAsk` (new, managed) | Claude fetches allowed sites without asking, even if a rule makes it ask about all others |

The two Bash rows follow from one rule: auto mode now checks a sandboxed Bash command like any other.

Hooks also have more to work with. Tool, permission and Stop hooks receive two new values, `model` and `context_window.context_window_size`. Teams that watch Claude Code through OpenTelemetry gain the cost and context window size of each request, an event for plugins that don't load, and `canonical_model`, a name for the model that stays the same on every provider.

One further sandbox change concerns installation. The sandbox now looks on the PATH for `@anthropic-ai/sandbox-runtime`. Where Java tools lose the network, the remedy is to reinstall the package with `--prefix ~/.npm-global`.